An organization controls separately whether installed artifact apps may request desktop features from members and whether they may request full access to a member's computer. The Claude Compliance API reports changes to these two settings under different names through `GET /v1/compliance/activities`. When the full computer access setting changes, the `ClaudeOrganizationSettingsUpdated` activity includes an update of type `artifact_app_full_access_enabled`. When the change concerns desktop features such as keyboard shortcuts and notifications, the update's type is `artifact_app_permissions_enabled`.